A line of PHP output reading `Environment ID: env_...` shows that a Claude Managed Agents environment has been created. The printed value is the `id` of the returned object, and a session later receives it as `environmentID`. Producing it takes a name string and an associative configuration array, passed as the named arguments `name` and `config` to `$client->beta->environments->create` in the Anthropic PHP SDK.

```php
$config = ['type' => 'cloud', 'networking' => ['type' => 'limited', 'allow_package_managers' => true, 'allow_mcp_servers' => true]];

$environment = $client->beta->environments->create(name: 'build-env', config: $config);
echo "Environment ID: {$environment->id}\n";
```